A comic-book marketplace has a Java pricing service and a TypeScript storefront, both calling Claude. A script groups dependencies by license for an internal inventory, and its author is deciding how to label the Claude packages in each half.

The Claude API SDKs move from the MIT License to the Apache License, Version 2.0, with their first releases for API version `2026-10-21`; earlier versions stay MIT. In Java the label can go by group, since the change covers every `com.anthropic` artifact.

TypeScript needs a check per package. `@anthropic-ai/sdk` switches at 1.0.0, and the platform packages each change license in their own 1.0.0 release: `@anthropic-ai/bedrock-sdk`, `@anthropic-ai/vertex-sdk`, `@anthropic-ai/foundry-sdk`, `@anthropic-ai/aws-sdk` and `@anthropic-ai/google-cloud-sdk`. A platform package below 1.0.0 is still MIT. Only the inventory needs updating, as the license change requires no code edits.